**Is there a "try the token, carry on regardless" option?**

There is: the `best_effort` redemption mode. Fallback credit, in beta on the Claude Messages API, lets a retry on another model send the token from a refusal to avoid paying to cache the conversation twice. Sent as a bare string, a token that fails produces a 400 error. Sent as an object with this mode, a failed token doesn't block the retry, and the answer arrives at the normal price. In Python:

```python
response = client.beta.messages.create(
    model="claude-opus-4-8",
    max_tokens=1024,
    cache_control={"type": "ephemeral"},
    messages=messages,
    fallback_credit_token={"token": token, "mode": "best_effort"},
    betas=["fallback-credit-2026-07-01"],
)
```

Here `token` is `fallback_credit_token` from the refusal's `stop_details`. To learn whether the discount was applied, look for `redeemed` in the retry's `usage.fallback_credit`.